An IP literal, a port other than 443, or a scheme other than `https` is not acceptable in any issuer or JWKS URL that Anthropic has to fetch for Workload Identity Federation on the Claude API. The hostname must also be a public DNS name resolving to public IP addresses. These limits bind only the URLs Anthropic fetches. An internal hostname can therefore appear in the issuer URL when the JWKS source (the way Anthropic gets the signing keys) is `inline` or `explicit_url`, since those modes use plain string comparison on `issuer_url`.